**Q: Honestly, an opt-in switch sounds like a fair compromise to me. Servers that want to send sampling requests unprompted could flag it, and everyone else ignores it. Why didn't MCP go that way?**

SEP-2260, the Model Context Protocol proposal created 2026-02-16, looked at exactly that idea, a `sampling.standalone`-style capability flag, and rejected it on two grounds. The flag adds complexity for a use case with no known demand: GitHub research found only one implementation of the standalone pattern, owned by the proposal's author. It also contradicts the "nested" design principle, under which MCP server requests such as sampling and elicitation operate reactively within other client-initiated operations, like a tool call, resource request or prompt. The proposal is Final; later protocol changes appear in the current MCP specification and changelog.